# Decision guide: the HIPAA configuration or ZDR for Claude Code

A Claude Enterprise organization that has enabled HIPAA and accepted Anthropic's Business Associate Agreement (BAA) can bring Claude Code under that agreement in two ways. One is the HIPAA configuration, an organization setting for Claude Code (local mode) and Cowork (local mode), meaning sessions on a member's computer in the terminal or Claude Desktop. The other is zero data retention (ZDR) for Claude Code, which is available for qualified accounts only.

**If you have not applied the configuration:** members can still use Claude Code and Cowork wherever an Owner has them turned on. Claude Code in the terminal and the Code tab is covered through ZDR if you have it, and is not covered without it. Cowork is not covered in this state, so protected health information has to stay out of it.

**If members need Covered Models:** these models, such as Claude Fable 5, need 30-day data retention. With the HIPAA configuration applied, they are available and covered in both local products. Claude Code cannot use them while the organization has ZDR for Claude Code, unless Anthropic has expressly authorized it for that organization.

**If you need to review sessions:** with the configuration applied and the Compliance API turned on for the organization, local Claude Code and Cowork sessions appear in that API, and the BAA covers this. A session can be read for up to 30 days. Claude Code sessions are not captured while ZDR for Claude Code is in place.

**If members need Cowork under the BAA:** apply the HIPAA configuration, because ZDR for Claude Code does not bring Cowork under the agreement.